Priya runs purchasing for a restaurant group and has built a small script that pastes supplier price lists, last month's invoices and her own questions into one long message for Claude. The answers have started to blur things together: a note she wrote gets treated as part of an invoice, and two suppliers' lists are read as one.

The fix is XML tags, which are labels in angle brackets placed around a block of text, with an opening tag such as `<invoices>` and a closing tag such as `</invoices>`. When a prompt holds a lot of content, Claude can sometimes struggle to work out which pieces of text go together or what each section stands for. Tags are a simple way to add structure and clarity, especially when a script interpolates (inserts) large amounts of data. Priya wraps each pasted block in its own tag pair and leaves her questions outside them.